A warehouse software developer wants different levels of scrutiny for his inventory MCP server at different stages of a job: close review at first, automated screening later, and no special treatment at the end. In the TypeScript Agent SDK, the `Query` method `setMcpPermissionModeOverride(serverName, mode)` covers all three through its `mode` argument.

- `'default'` makes Claude Code evaluate that server's tool calls as Manual mode does.
- `'auto'` routes them through the auto mode classifier. Claude Code rejects this value when the classifier isn't available to the session.
- `null` clears the override.

```typescript
await q.setMcpPermissionModeOverride("inventory", "default");
await q.setMcpPermissionModeOverride("inventory", "auto");
await q.setMcpPermissionModeOverride("inventory", null);
```

Here `q` is the `Query` object returned by `query()`. The override matters only while the session is in `bypassPermissions` or `auto` mode. The method needs TypeScript SDK v0.3.187 or later and streaming input mode.